**Q: My weather tool looks cities up in a dict keyed by name. The user said Paris, so I assumed Claude would send exactly "Paris". Can I count on that?**

Not safely. Claude Sonnet 5.5 (`claude-sonnet-5-5`) may pass "Paris, FR" for a `location` string where your lookup expects a bare city name, so the tool implementation may need to normalize its input. The mock weather tool in the Claude Cookbook notebook on extended thinking with tool use keeps only the part before the first comma. A shortened Python version:

```python
def weather(location):
    location = location.split(",")[0].strip()
    weather_data = {"Paris": {"temperature": 65, "condition": "Rainy"}}
    return weather_data.get(location, {"error": f"No weather data available for {location}"})
```

Both "Paris" and "Paris, FR" now match the same key, and an unknown location returns an error dictionary.